**Changing the inference geography for one session only**

Sometimes one Claude Managed Agents session should have its model requests served from a geography other than the one its agent uses, while the agent definition is shared with other sessions and should stay as it is. The move can be made at session creation, as long as the workspace's `allowed_inference_geos` includes the new geography. The mechanism is `agent_with_overrides`, passed on `sessions.create`.